Deployment webhooks in Claude Managed Agents (beta) cover the lifecycle of scheduled deployments. `deployment.created` reports a new scheduled deployment, and `deployment.updated` reports changed properties, such as an updated schedule. `deployment.paused` and `deployment.unpaused` mark a pause and its end, when the schedule resumes. `deployment.archived` reports archival, and `deployment.deleted` reports permanent deletion.